**App, page, element and function workflows in WeWeb through Claude**

Backend workflows are not the only workflows that can be created in a WeWeb project using Claude. App workflows have `createAppWorkflow`, page workflows have `createPageWorkflow`, element workflows have `createElementWorkflow`, and function workflows have `createFunctionWorkflow`. To create an environment variable, the listed tool is `createEnvVariable`. These five names sit in the tool list of WeWeb, the Claude marketplace plugin for WeWeb's no-code editor.